**Holding a family-tree export until the chart is stored**

A genealogy site has an agent on a self-hosted Claude Managed Agents server render ancestor charts. Its Python SDK backend must pause after each turn until the chart can be fetched. The preview event `session.files_synced`, which is subject to change, marks the moment the server finishes copying a turn's outputs. With the client pointed at the server:

```python
client = Anthropic()
session_id = os.environ["SESSION_ID"]
betas = ["managed-agents-2026-04-01", "self-hosted-files-2026-12-09"]
event_types: list = ["user.tool_result", "session.files_synced"]

for _ in range(60):
    events = client.beta.sessions.events.list(
        session_id, types=event_types, order="desc", limit=1, betas=betas
    )
    if events.data and events.data[0].type == "session.files_synced":
        print("Files synced")
        break
    time.sleep(5)
```

`event_types` is annotated as a plain `list` because the SDK has no type for `session.files_synced`. Sixty checks, 5 seconds apart, cap the wait at 5 minutes. The cap matters because the event never arrives for a turn that changed no outputs.